**Q: If our gateway turns down Claude Tag's token, I'd expect Claude to report a 502 `injection failed`. We're seeing a plain 401. Is that a different bug?**

A 401 is what a refusal from a gateway normally looks like. When a gateway connected through Claude Tag's federated agent access refuses Claude's token, the gateway's own response reaches Claude. Claude then reports whatever status your gateway returned, usually 401 or 403. The HTTP 502 `injection failed` reason most often covers a different situation, in which AWS, Google Cloud's token exchange, or your authorization server refuses to exchange Claude's identity token.